The Dash plugin for Claude, which connects Claude to Dash, the macOS API documentation browser, exposes four tools:

- `list_installed_docsets`
- `search_documentation`
- `load_documentation_page`
- `enable_docset_fts`

They correspond to the plugin's stated functions: listing installed docsets (the documentation sets in Dash), searching across documentation and code snippets, loading full documentation pages, and enabling full-text search for specific docsets.